A ticketing startup wants Claude to use the refund runbooks in its support channel. The developer copied the channel's identifier out of Slack and is about to paste it into a Python script.

That value is the wrong one. To attach a Claude Tag Bundle (a named set of access such as repositories and connectors) to a channel, the Claude Tag API expects its own channel ID, which starts with `slch_` and isn't Slack's ID. After finding it, pass the Bundle's `capp_` ID and a Slack channel target:

```python
client = anthropic.Anthropic()

target = client.beta.organization.claude_tag.bundles.targets.create(
    "capp_011CZkZjLP1cWxj5EtMmdgbq",
    target={
        "type": "slack_channel",
        "slack_channel_id": "slch_011CZkZmRt4vNq8sHbYw2KdX",
    },
)

print(target.id)
```

The API is in beta for Claude Enterprise organizations only. The call needs an Enterprise Admin API key with `write:claude_tag`, and the channel must already be set up for Claude Tag.